**SMART EHR launch flow: the opening steps**

The EHR launch flow is the SMART on FHIR authorization sequence that starts inside an electronic health record (EHR) system. In the fhir-developer skill of Anthropic's Claude for Healthcare plugin, the EHR redirects to the app with `iss` and `launch`, the app discovers the authorization endpoints from the FHIR server, and the app redirects to authorization. The user then authenticates and authorizes.

```
GET https://app.example.com/launch?iss=https://fhir.hospital.org&launch=abc123

GET https://fhir.hospital.org/.well-known/smart-configuration

GET https://auth.hospital.org/authorize?
  response_type=code&
  client_id=my-app&
  redirect_uri=https://app.example.com/callback&
  scope=launch patient/Patient.rs patient/Observation.rs&
  state=xyz789&
  aud=https://fhir.hospital.org&
  launch=abc123
```